**Value and default of `sandbox.network.httpProxyPort`**

In Claude Code settings, `sandbox.network.httpProxyPort` holds a number, and that number is a local TCP port where your own HTTP proxy for the sandbox is reached. The key is unset by default, and in that state Claude Code starts a proxy of its own for HTTP traffic. If your proxy runs on another machine, set the `HTTPS_PROXY` environment variable instead of this key.

```json
{
  "sandbox": {
    "network": {
      "httpProxyPort": 8080
    }
  }
}
```